Volatile traffic with sudden, intense spikes in activity "demanded a solution that prioritized high availability to handle these surges seamlessly," according to Varsha Mahadevan, who was describing the crypto economy as Senior Engineering Manager at Coinbase. Anthropic's case study on the exchange's use of Claude lists what else the unpredictable trading volume and inquiry load required: rapid scaling for demand surges, automation of routine inquiries, help for human agents, a better-functioning help center, and strict security and compliance standards throughout.